The minutes given to a lesson's phases should add up to the lesson's length, which the `k12-lesson-plan-creation` skill in anthropics/k12-teacher-skills stores as `shared.duration` in its `lesson.json` content file. Each phase carries its minutes in a `phase_header` block, which displays like an h2 heading with the time attached. Other sub-sections within a section are headed by a plain `h2` block. A title that sits over a single block, for instance a table, a group of lists or the look-fors, is an `h3`.

```
{type: phase_header, name, minutes}
```